A pharmacy's software contractor has given Claude a stock-lookup tool. She wants to find where the arguments of that tool are described, so she can see which ones exist and which are mandatory.

The beta Messages API of the Claude API describes them with `BetaResponseToolInputSchema`, the JSON schema (draft 2020-12) for a tool's input. It defines the shape of the `input` that the tool accepts and that the model will produce. Its fields are:

```
type: "object"
properties: optional map[unknown] or null
required: optional array of string or null
```

`type` is always `"object"`. The `properties` map and the `required` array of strings are both optional and may be `null`, so her code should handle their absence. One schema serves both sides: what her tool takes in and what the model generates for it.